Knitting patterns on a craft site live as Markdown files, and a developer wants an agent to convert the measurements to metric. She sketches a backend that writes each pattern straight into the agent's folder over HTTP and reads it back the same way.

Self-hosted Claude Managed Agents has no API that serves a sandbox's working directory, so that design has nothing to call. Her deployment runs on Kubernetes, where the options are the same as on Docker Compose:

- **Getting files in:** attach Git repositories to the session.
- **Getting files out:** have the agent upload the files or run `git push`.
- **Either direction:** use the Files API to attach files to a session and download its outputs.

If the patterns are already in Git, she can attach that repository and tell the agent to finish with `git push`. A single loose pattern can be attached through the Files API.